`updated_at` is a read-only string on the Anthropic Terraform provider's `anthropic_beta_claude_tag_slack_workspace` data source. It is the time Claude Tag's record of the Slack workspace last changed. Every change to a setting moves it, but it can also move when something that no response holds changes. A later value therefore says to read the workspace again, not that a setting changed. Attaching or detaching a Bundle does not by itself move it.

```hcl
output "record_changed" {
  value = data.anthropic_beta_claude_tag_slack_workspace.main.updated_at
}
```